**Our telemetry goes into Honeycomb through OpenTelemetry. I assumed Claude could look at it through the Honeycomb connector. Is that right?**

Yes. The Honeycomb connector, listed in the Claude marketplace, lets Claude query and explore the observability data held in your honeycomb.io account. That covers data that arrived through OpenTelemetry, and it also covers data from dozens of other sources, so OpenTelemetry is one option among many. The listing's short description is "Query and explore observability data and SLOs", which means service level objectives are part of what Claude can look at alongside the observability data itself. The listing has an "Add to Claude" button for connecting it.